Building a cURL call for Claude Enterprise analytics involves three pieces. The `anthropic-version` header has to be present, the `x-api-key` header has to hold the organization's Analytics API key, and the URL has to point at an endpoint beneath `https://api.anthropic.com/v1/organizations/analytics/`. That path is the home of the Claude Enterprise Analytics API, which is available to Claude Enterprise organizations.